Searching Claude Enterprise connector adoption results for the string `atlassian_MCP` will not match the name that is reported, and neither will `mcp-atlassian` or `Atlassian MCP server`. All three variants are returned as `atlassian`, because names are normalized across sources. This behavior belongs to the connector usage endpoint of the Claude Enterprise Analytics API, so lookups should use the normalized form.